The Claude Agent SDK for Python received its name in version 0.1.0. Until that release, Anthropic's Python library had been called the Claude Code SDK. The new name was chosen to better reflect what the library can do: build AI agents across all domains, not just coding. Version 0.1.0 also carried breaking changes, including the rename of the options type `ClaudeCodeOptions` to `ClaudeAgentOptions` to match the new branding.